Bundles that the Claude Tag API can't change are edited only in claude.ai. A Claude Tag Bundle holds domain entries, the rules that control which services Claude can reach. One Bundle in this claude.ai-only group is the one that an on-call setup attaches. The Claude Tag API itself is in beta and available to Claude Enterprise organizations only.